**Business API Inbox for WhatsApp: an overview**

Business API Inbox for WhatsApp is a plugin in the Claude marketplace. Its maker is IniTech Software (TimelinesAI), and its purpose is to let a person manage a TimelinesAI WhatsApp Business API inbox from Claude. The listing names sales and support teams as the intended users.

The work that the plugin supports starts with triage, meaning the step of finding which chats need a reply. Once those chats are found, five actions are available from Claude: replying, sending approved templates, labelling a chat, assigning it and closing it. Two of these, the reply and the approved template, send a message. The other three, the label, the assignment and the close, are applied to the chat itself.

One prerequisite governs all of this. The plugin needs a WhatsApp Business API number, and that number must be connected to TimelinesAI. A team that has no such number yet is not shut out, because one can be set up in TimelinesAI.

In summary, IniTech Software (TimelinesAI) supplies a plugin through which a sales or support team with a connected number can locate unanswered chats and act on them from Claude.